**Spotting a new tag key for Claude projects**

When someone sets up a new tag key for Claude projects, a cost code for instance, the event shows up in the Compliance API activity feed. The record points to the key through a tagged ID that looks like "tkey_01Ab...", stored in the field `claude_project_tag_key_id`. The activity's type is `claude_project_tag_key_created`, and passing that name in the `activity_types[]` query parameter narrows the feed to these creations:

```
GET /v1/compliance/activities?activity_types[]=claude_project_tag_key_created
```